A 3P update, in the guide that Anthropic's internal-comms skill provides in the anthropics/skills repository, represents the work of a team across a time period. That period is almost always one week. The update is divided into three sections, named Progress, Plans and Problems, and those three words are what the abbreviation 3P stands for.